Tomasz administers a Claude Team plan for an architecture firm. One of the designers tells him that she wants Claude to do an in-depth, multi-search investigation of timber construction methods. She mentions in passing that she keeps web search switched off in her chats.

The feature she wants is Research, in which Claude runs multiple connected searches and returns a thorough answer with citations. Her plan qualifies, since Research is available on Pro, Max, Team and Enterprise in Claude on the web, Claude Desktop and Claude Mobile. Her web search habit is the obstacle. Research depends on web search and functions only when web search is turned on.

Tomasz tells her to turn web search on, then click the "+" button at the bottom left of the chat interface, choose "Research," and ask her question about timber construction.